**Ran `/effort` mid-turn in Claude Code. When does the new level kick in, and can I get it applied to the work that's already running?**

Claude Code executes `/effort` as soon as you send it, but the new effort level applies to the next message you send. To have it start inside the turn Claude is already working on, queue a message while Claude is running tool calls: type something and press `Enter`. Claude Code passes a message queued during tool calls to Claude once those calls finish, within the same turn, which is how the new level begins before the turn ends.